# Briefing: what a `/portfolio-status` report contains, top to bottom

**Subject.** `/portfolio-status` is a skill in the litigation-legal plugin, part of Anthropic's claude-for-legal repository on GitHub. It gives in-house counsel a rollup of risk distribution, upcoming deadlines, stale matters, materiality totals, stage distribution and anomalies.

**When it applies.** Questions like "how many open matters" or "where do we stand" are its triggers, as is a request for status across every active matter. The report is designed for a counsel with three minutes before the next call who needs to see what they own, what needs attention and what is slipping.

**Risk.** Four bands appear. Critical and High list each matter by its slug, or short identifier. Medium and Low give a number only, and `--risk=medium` expands the Medium row.

**Deadlines.** Upcoming dates are sorted into those within 14 days, 15–30 days and 31–60 days. Overdue ones are kept out of this table and flagged on their own.

**Materiality.** Matters are counted as Reserved, Disclosed, Monitored or None. A total exposure figure, taken at the midpoint, is shown for Reserved and Disclosed alone. The skill warns that these midpoints are rough and should carry a label saying so.

**Stage.** A table spreads matters across pleadings, discovery, dispositive motions, trial prep, settlement and appeal.

**Ending.** One or two sentences of closing advice on what to look at first are added only when something truly stands out. The skill then directs Claude to finish with a next-steps decision tree fitted to the rollup. Its starting point is five default branches: draft the X, escalate, get more facts, watch and wait, and something else. The lawyer chooses among them.